**A change cut our Claude API wait but raised cost per task. How should I label it in the latency report?**

Label it kept and note that it is a trade. In a measured latency search, "kept" means the change did its job on this workload, which usually is a shorter wait on the metric you chose. Any kept change that costs quality or money is also a trade, and the report should say which it costs. Changes that act as limits are judged differently: a limit is kept when quality held, and you record how many tasks it ended and the new worst case. Add a one-line reason to the status. The trade label matters later, because trades are added to combinations one at a time.